Netlify Skills, a plugin that brings Netlify platform knowledge to Claude Code, has example prompts on its listing that deal with caching, deployment and AI traffic. They read "Set up caching headers and CDN purging for my API routes", "Deploy my site with the Netlify CLI and set up environment variables" and "Route AI requests through the Netlify AI Gateway".